Deng, a sysadmin at a logistics firm, is moving a plugin's command-checking script onto a server that developers reach through Claude Desktop SSH sessions. His first attempt put one script in his own home folder, without its rules file.

To define a plugin's hook in Claude Code managed settings on a remote machine, he needs more than that script. He copies the hook definition from the plugin's `hooks/hooks.json` file. He also copies every script that the hook runs, along with the files those scripts read, from the plugin to a folder on the remote machine, such as `/opt/claude-hooks/scripts/`.

Permissions come next. Every user that the hook applies to needs permission to read the folder and run the scripts. Only an administrator should be able to write to the folder, its contents, or its parent folders. These permissions still don't make the hook tamper-proof, because it runs under each user's login.